**I'm new to fund operations. A colleague said I can check on a fund's closings in Carta just by asking in chat. Is that true?**

Your colleague is right, provided that you use the Carta Investors plugin from the Claude marketplace. Its carta-closings-companion skill lets you work a fund's closings from chat. The listing gives sample requests, where {fund} stands for the fund's name: "show closing contacts for {fund}", "who are the prospects on {fund}?", "which LPs have countersigned?" and "what have LPs entered so far". LPs are the fund's limited partners. The skill goes beyond lookups, since you can also ask it to invite an investor to subscribe.